**Which Docker Compose hosts get the corrected MCP tunnel value applied?**

Only hosts with an edited `.env` or a changed token are touched at the end of a domain or ID correction on a Claude Enterprise MCP tunnel that uses your own server certificate. Work through them singly and never all together. A cluster install has no host list, so the same action happens in the cluster. This closing action of the own-certificate procedure is called applying the change.